**Deny Connector Request and member notification**

Deny Connector Request, the Claude API endpoint `POST /v1/organizations/connector_requests/{directory_connector_id}/deny`, does not email the members it denies. Those members, who were waiting on a connector from the connector directory, see the outcome in claude.ai. The endpoint belongs to the Connectors API, which is in beta and requires the header `anthropic-beta: ce-connectors-2026-09-16`. Access is limited to Claude Enterprise organizations, with Claude Platform (Claude Console) organizations and organizations with HIPAA readiness enabled left out.